**Two kernel modules to block on a runner's VM**

Diego builds base images for a media company and has finished the firewall file for the Linux VMs that will run Claude Code self-hosted runners. His checklist asks whether the kernel needs changes too. It does: with the self-hosted Agent Proxy (public beta), the runner egress rule limits a runner's outbound traffic to the proxy, and applying it on a VM includes blocking the `smc` and `rxrpc` kernel modules.

This command on the VM keeps both from loading by writing `/etc/modprobe.d/claude-runner.conf`:

```bash
printf 'install smc /bin/false\ninstall rxrpc /bin/false\n' | sudo tee /etc/modprobe.d/claude-runner.conf
```

Diego puts the setting in the VM image. On a VM that is already up, he would reboot before starting the runner.